A developer sketching an assistant for a courier business realizes that the assistant must know where streets, shops and depots actually are, and how to travel between them. He asks what kind of company supplies that layer. Mapbox, whose connector appears in the Claude marketplace, describes itself as a provider of location infrastructure for AI. In Mapbox's words, this lets people "build agents and apps to understand the physical world with live maps, place search, routing, and current location data." Those four parts match what the courier assistant needs: a map to display, a way to look up places, directions between them, and data that is current. The Mapbox connector is the piece that ties this infrastructure to Claude.